**Where to retry a refused turn on another model**

Suppose a call to `/v1/messages` with the Resumable Messages beta (`resumption-2026-10-08`) turned on is refused, and the response includes a token for retrying the turn on a different Claude model. Queuing that retry in a Message Batch won't work, since batches don't take this kind of token. The retry belongs on `/v1/messages`, the same endpoint that returned the refusal. The token in question is the `available_on_other_model` token.